**My subprocess wrapper captures two streams. Which one goes back to Claude after a bash tool command?**

Both of them. For the bash tool on the Claude API, the `tool_result` block, which is how your application reports what a command produced, should hold stdout (standard output) and stderr (standard error) together. Returning stdout alone is incomplete. Since the bash tool is a client tool and the command runs in your application's own session, whatever you leave out of the `tool_result` never reaches Claude. If a test run writes its summary to stdout and a warning to stderr, put the two into that command's one result before sending it.